**From an AWS region to a working secret store**

To keep vault credential secrets for self-hosted Claude Managed Agents in `us-east-1` on AWS Secrets Manager, under the prefix `cma-server/prod/`, put those values in the server's settings file:

```yaml
secret_store:
  type: aws_secrets_manager
  region: us-east-1
  prefix: cma-server/prod/
```

Authentication to AWS follows what the server does for inference. Permission is a separate step: the identity that the server runs as needs a policy attached. That policy comes from the archive's `iam/aws-secrets-manager-policy.json`, after its placeholders are replaced.